The cache read rate in Claude's prompt caching is a share of the model's base input price, and the share varies by model. Claude Fable 5 follows the usual figure of 10%, paying $1 per million tokens against a $10 input price. Four models charge 5%: Claude Opus 5.6, Claude Opus 5.5, Claude Sonnet 5.6 and Claude Sonnet 5.5. Another four charge 2.5%: Claude Fable 5.2, Claude Mythos 5.2, Claude Fable 5.1 and Claude Mythos 5.1.